The Light connector in the Claude marketplace, which links Claude to the Light finance platform, lists tools beyond those named for bills, cards and expenses. They include `attach_files`, `list_documents`, `read_documents`, `create_support_ticket`, `get_batch_operation_status` and `google_search`. Three more have "skill" in their names: `load_skill`, `delete_user_skill` and `delete_system_skill`. The listing gives these names without individual descriptions.